A backend developer who works in several AWS regions updates the runtime settings of the long-horizon coding agent demo. Afterward, sessions never start, and there is no comment on the issue and no log anywhere.

`LEARNINGS.md` in the archived `anthropics/riv2025-long-horizon-coding-agent-demo` repository identifies a shell `AWS_REGION` leak as the root cause of sessions silently never starting. Running `make update-runtime-env` from a shell with the wrong `AWS_REGION` exported baked that value into the runtime's environment. All secrets were in the target region, so Secrets Manager lookups broke and `get_github_token()` returned `None`.

The handler immediately yielded an error and returned, with no GitHub comment, no SSM write and no CloudWatch logs, because the OTEL log exporter never ran long enough to export. The failure was invisible on every observability channel. Passing the region explicitly avoids it:

```bash
make update-runtime-env AWS_REGION=<REGION>
```